**Q: New to MCP here. What's `cacheScope` in the tools list response, and what can I put in it?**

`cacheScope` indicates the intended scope of the cached response, that is, how widely a stored copy may be reused. In the Model Context Protocol (MCP) 2026-07-28 schema it is a required field of `ListToolsResult`, the result a server returns for `tools/list`, and it accepts exactly two values:

```typescript
cacheScope: "public" | "private";
```

The field is analogous to HTTP's `Cache-Control: public` versus `Cache-Control: private`. With `"public"`, the response may be served across authorization contexts, and with `"private"` it may be reused only within the same one. It works alongside `ttlMs`, the separate field that hints at how many milliseconds the response may be cached.